**`models[]` and ID filters: unknown values match nothing**

`models[]` and the API key and workspace ID filters of Claude's beta Usage and Cost Analytics API don't reject values they fail to recognize. An unknown API key ID, an unknown workspace ID, or a misspelled model name matches nothing, and no error comes back. The legacy Usage and Cost API differs here, since it returns an error for an unknown API key or workspace ID. Each filter list in the Analytics API takes up to 100 values.